**Our MCP server wraps a third-party API. Could the client just give us the user's token for that API so that we forward it along?**

The Model Context Protocol (MCP) authorization specification (version 2026-07-28, for HTTP-based transports) forbids this on both ends. A client MUST NOT send an MCP server any token except one issued by that server's own authorization server, which is the component that issues access tokens for use at the MCP server. The server, for its part, MUST accept only tokens that are valid for its own resources. It MUST NOT accept any other token, and it MUST NOT transit one, meaning pass it through to another service. A token meant for the third-party API is outside what your server may receive or relay.